# Worked Example: Segment Growth in the earnings-preview-single Skill

This example follows one number, year-over-year (y/y) segment growth for Q3 2025, through the `earnings-preview-single` skill in the S&P Global plugin of `anthropics/financial-services`. The rows are the skill's own sample data for ticker `D`.

**Fetching.** In Phase 5, Financial Data Collection, Claude is instructed to call `get_segments_from_identifiers` with `segment_type="business"`, `period_type="quarterly"` and `num_periods=8`. Four periods would fall short. A y/y figure compares a quarter with the same quarter one year earlier, so Q3 2025 needs Q3 2024, which is the 5th quarter back.

**Saving.** The response goes straight into `/tmp/earnings-preview/segments.csv`, whose columns are ticker, period, segment_name, revenue and source:

```
ticker,period,segment_name,revenue,source
D,Q3 2024,Dominion Energy Virginia,2762000000,get_segments_from_identifiers(identifier='D',segment_type='business',period_type='quarterly')
D,Q3 2025,Dominion Energy Virginia,3311000000,get_segments_from_identifiers(identifier='D',segment_type='business',period_type='quarterly')
```

**Waiting.** Both numbers are now on disk, but Phase 5 is for raw data only. The skill says not to calculate margins or growth rates yet, since calculations happen in Phase 6.

**Calculating.** In Phase 6 Claude reads the file back and matches the segment by name to its year-ago quarter. For Dominion Energy Virginia, (3311000000 − 2762000000) / 2762000000 works out to about 19.9%.

**If a row is missing.** Suppose the API response had contained no Q3 2024 data for a segment. The skill then forbids estimating or fabricating the prior-year value, and the report must state "y/y not available" instead.